Which Python call you pick inside a Claude SDK tool runner (beta) loop decides who records the turn. To lift the output limit to 2048 tokens while the runner keeps adding the assistant message and tool result for you, change the parameters alone with `runner.set_messages_params(lambda params: {**params, "max_tokens": 2048})`. To control what enters the conversation, accept that the automatic append is suppressed for that iteration and include the assistant message and tool result yourself. The method that hands you that control is `append_messages()`.